**Comparing the four modes of `/legal-hold`**

The `/legal-hold` skill in the `litigation-legal` plugin (Anthropic's anthropics/claude-for-legal repository) takes a matter identifier, called a slug, and one of four flags. If no flag is given, it prompts the user. Custodians are the individuals who receive the hold notice.

| Flag | Captures | Produces | Log effect |
|---|---|---|---|
| `--issue` | scope, custodians, date range, systems | `legal-hold-v1.docx` | updates `legal_hold` fields, appends a history entry, sets `next_refresh` (default six months out) |
| `--refresh` | scope and custodian changes | the next version of the notice; flags departed custodians | updates `last_refresh` and `next_refresh` |
| `--release` | release date, retention instruction | a release notice | sets `released:` |
| `--status` (no slug) | reads `_log.yaml` | a portfolio-wide hold report | reports on the log |

`--issue` is the first issuance. It is required when `legal_hold.issued == false` and the matter is active or reasonably anticipated.

The three modes that act on a single hold share a precondition, a conflicts gate that the skill calls unbypassable. When the slug is absent from `_log.yaml`, Claude is told to refuse to issue, refresh or release and to direct the user to `/litigation-legal:matter-intake`. Intake is the step that runs the conflicts check. It also creates the log row that holds `last_refresh`, `next_refresh` and `released`, so a hold on an unintaken matter would have nothing to be tracked against.

They share a final step as well. The skill instructs Claude to show the user the draft notice and the log diff, and to confirm before writing anything.